# Worked example: one delegation, from creation to archive

A multiagent session in Claude Managed Agents (beta, header `managed-agents-2026-04-01`) has a subagent named `code-reviewer`. A Python client watches the primary thread, which is the session-level stream at `/v1/sessions/{session_id}/events/stream`.

When the primary thread's agent delegates a review, the client can expect these kinds of events there:

- `session.thread_created`, giving the new `session_thread_id` and the `agent_name`.
- `agent.thread_message_sent`, the task, with `to_session_thread_id`, `to_agent_name` and `content`.
- `session.thread_status_running`, as the thread begins activity.
- `agent.thread_message_received`, the reviewer's report or question, with `from_session_thread_id`, `from_agent_name` and `content`.
- `session.thread_status_idle`, whose `stop_reason` tells why the agent stopped to await input.

To read the reviewer's messages in detail, the client streams the reviewer's own thread and stops once it is idle:

```python
with client.beta.sessions.threads.events.stream(
    thread.id,
    session_id=session.id,
) as stream:
    for event in stream:
        match event.type:
            case "agent.message":
                for block in event.content:
                    if block.type == "text":
                        print(block.text, end="")
            case "session.thread_status_idle":
                break
```

With the review finished, the client chooses to release the thread's place among the 25 child threads that a session may have:

```python
archived = client.beta.sessions.threads.archive(thread.id, session_id=session.id)
print(archived.status, archived.archived_at)
```

The call works because the thread is `idle`, and it would also work had the thread been waiting on `requires_action`. A thread still running would first need an interrupt:

```python
client.beta.sessions.events.send(
    session.id,
    events=[{"type": "user.interrupt", "session_thread_id": thread.id}],
)
```

The fourth lifecycle event, `session.thread_status_terminated`, reports a thread that has ended, with archiving as one cause.